While reading traffic on her company's LLM gateway, Mei, a site reliability engineer, looks for the calls that vet Claude's actions in Claude Desktop. She expects an extra call per action and finds only ordinary model requests, so she suspects the vetting is broken.

What she sees matches how the default review in Auto mode works. The model provider behind the gateway reviews Claude's actions, and the session asks for that review inside its normal request. The provider's decisions, called verdicts, travel back together with the response. For any action that gets a verdict, the session makes no separate request. Mei will find the evidence within the usual traffic: the request describes the session to the provider, with details such as folder paths and a user name. Claude Code's built-in safety check is the reviewer that sends requests of its own through the gateway.